Agentic workflows, as defined in Anthropic's "Building Effective AI Agents" guide, set the structure of how agents operate. That structure covers how the agents communicate, hand off tasks and collaborate toward shared objectives. The guide contrasts workflows with the dynamic behavior of individual agents: a workflow is predefined and static. It names two common agent workflow patterns, sequential and hierarchical.